**`--skill-catalog-max-skills` and `--skill-catalog-max-bytes`**

`--skill-catalog-max-skills <n>` and `--skill-catalog-max-bytes <n>` set the budget for a skills verification run in the Model Context Protocol (MCP) Inspector. The first caps the number of skills, and the second caps the bytes read. They override the file's `skillCatalogMaxSkills` and `skillCatalogMaxBytes` settings respectively. Only the CLI and TUI clients have these flags; the web client does not.

```bash
mcp-inspector --tui --config ./mcp.json --skill-catalog-max-skills 10 --skill-catalog-max-bytes 100000
```